`/review-contract` is one of the skills in Claude's Legal plugin, a skill being something that teaches Claude to do a single task. It reviews a contract against the organization's negotiation playbook. In doing so, it flags deviations, generates redlines, and provides business impact analysis. With the plugin added, typing `/review-contract` in any chat runs it.